A DevOps engineer is wiring a nightly job that creates Zoom accounts with no person signed in. He has the app's client ID, secret and account ID as environment variables and needs to turn them into a token.

The Zoom plugin's `getAccessToken` helper uses Server-to-Server OAuth for this:

```javascript
async function getAccessToken() {
  const credentials = Buffer.from(
    `${process.env.ZOOM_CLIENT_ID}:${process.env.ZOOM_CLIENT_SECRET}`
  ).toString('base64');

  const response = await axios.post(
    `https://zoom.us/oauth/token?grant_type=account_credentials&account_id=${process.env.ZOOM_ACCOUNT_ID}`,
    null,
    { headers: { 'Authorization': `Basic ${credentials}` } }
  );

  return response.data.access_token;
}
```

The POST has a null body; `grant_type=account_credentials` and `ZOOM_ACCOUNT_ID` travel in the query string. The client ID and secret are joined with a colon, base64-encoded and sent in an `Authorization: Basic` header. The token is read from `access_token` in the response and then serves as the Bearer token for the user and meeting calls.